`lib/anthropic/internal/**` is the runtime tier of the Anthropic SDK for Ruby, and it stays provider-agnostic and dependency-free. The gem ships its own Net::HTTP transport, multipart writer and SSE decoder, which lets it stream in both directions without pinning an HTTP stack on applications. Decoding that belongs to one provider is kept elsewhere: Bedrock's binary event-stream handling lives in `helpers/bedrock/` and is applied from that client's `provider_middleware`.